**Q: New to the Claude API. What does "effort" actually change, and what do I get if I never set it?**

The `effort` parameter governs how much thinking, tool calling, and self-verification a Claude model does. If you leave it unset you get the model's default, and on the Messages API that default differs by model. Claude Opus 5.5 defaults to `medium`, while Claude Sonnet 5.5 and Claude Fable 5.2 default to `high`.

Turning effort down usually lowers the cost per task and often speeds things up. The accuracy you lose has no fixed size, since it depends on both the task and the model. Try a few levels on a sample of your own requests to see the tradeoff for your workload.